A connector call in the transcript of a Claude session on a user's machine may have an `input` containing just a file reference, or a saved result consisting of just a file path and a brief preview. Both are expected output from the Compliance API's local session messages endpoint, which is available to Claude Enterprise organizations. The endpoint doesn't return the underlying text alongside the call when it is connector text kept in a file.